An HR generalist at a growing insurance brokerage retypes each new employee's details by hand, then works out from memory which software the job requires. All the personal and team data already sits in the company's HR system.

The `/onboarding` skill in Anthropic's HR plugin (anthropics/knowledge-work-plugins) has instructions for that case. When an HRIS connector is connected, meaning a link to the company's HR information system, written in the skill as the placeholder `~~HRIS`, the skill tells Claude to do two things. First, it pulls the new hire's details and the team org chart. Second, it auto-populates the tools access list based on the role, which is the Tools Access Needed part of the plan.

These steps depend on the connector being in place. Without it, the command still works standalone from the details the generalist provides.